An odd spike shows up on the dashboard of a spreadsheet-modeling assistant. Whenever a session is handed from Claude Fable 5.2 down to Claude Opus 5.5, the next reply is slower and costs more, though nothing fails.

This is expected. Claude Opus 5.5 can't read Claude Fable 5.2's thinking blocks, the parts of a conversation that hold the model's reasoning. The API removes them before Claude Opus 5.5 receives the request and doesn't bill for them. The request succeeds with text and tool calls intact, but later turns run without Claude Fable 5.2's reasoning. Higher cost and latency should be expected on the first turn after the switch.

Handing a session upward works differently. A conversation that goes from `claude-opus-5-5` to `claude-fable-5-2` keeps its earlier reasoning, because Claude Fable 5.2 reads Claude Opus 5.5's thinking blocks.